A developer of a robotics tooling product reads that delegating to cheaper helpers cost 4.2 points of pass rate in Anthropic's coding benchmark, and is about to reject the idea on that number alone.

That gap compares Claude Opus 5.5 with Claude Haiku 5.5 subagents and a delegation prompt against Claude Opus 5.5 alone, all at `medium` effort on Claude Managed Agents. Part of it, though not all, came from the evaluation's rules. Attempts were voided and counted as failures when the evaluation could not confirm that its safety checks saw every step. Only subagent configurations were hit: 72 of 2,010 attempts with the prompt, 57 in one run.

Redoing that configuration's part of the run gave a 3.6-point gap. Leaving out stopped or voided attempts on both sides gave 1.7 (4.4 fewer to 1.1 more). The developer should plan for some loss and test on real tasks.